The quarterly figure looks steep to Owen, a solo software contractor who puts money aside for retirement. He asks whether his final bill could come in lower.

It could. The calculation-assumptions reference of the tax-season-organizer skill, in Anthropic's small-business plugin, attaches notes to two items that the skill's estimate leaves out. It says the QBI deduction (qualified business income, Section 199A) can reduce federal tax by up to 20%. It also says retirement contributions, such as a SEP-IRA or Solo 401k, can significantly reduce the self-employment tax base, the share of net profit on which self-employment tax is calculated.

Neither item is included in Owen's estimate. The skill tells Claude to list both among the exclusions in every output and flag them so that his accountant applies them.